**The `installation_preference` field**

`installation_preference` is the field of a Plugin installation setting that holds the setting a target has for the Plugin, where the target is either the whole organization or one RBAC Group. In the Claude API's Plugins API for Claude Enterprise organizations, its named values are `required`, `auto_install`, `available` and `not_available`. A value that the API does not yet name is returned as stored.